To include BM25 tool search in a Claude Messages API request, add an entry to the `tools` array with one of two accepted types, `tool_search_tool_bm25` or `tool_search_tool_bm25_20251119`. Beyond `type` and `name`, the entry may carry `strict`, `defer_loading`, `cache_control` and `allowed_callers`, none of them required. The `name` value is fixed as `tool_search_tool_bm25`, which is what the model uses to call the tool and what `tool_use` blocks show.

```json
{
  "type": "tool_search_tool_bm25",
  "name": "tool_search_tool_bm25",
  "allowed_callers": ["direct"]
}
```